**Do I need to stand up Postgres or a Docker container before running Perseus Vault?**

No. Perseus Vault, the persistent memory plugin for Claude, is a single Rust binary with an embedded SQLite database, so the database comes inside the program instead of running as a separate server. It requires no Docker, no Postgres and no cloud service. Its Claude marketplace listing calls the design local-first and says it has zero cloud dependencies, which means the one binary with its built-in SQLite store is what holds Claude's memory from one session to the next.